**Q: We bought Claude Enterprise through AWS Marketplace. I keep reading that we have to prepay for credits, but is that true for us?**

No, upfront credits aren't part of your arrangement. A Claude Enterprise plan purchased through AWS Marketplace is billed the way sales-assisted Enterprise plans are: monthly in arrears, which means you pay after the period for what your organization actually consumed. What you read describes self-serve Enterprise plans, where usage is purchased ahead of time in credits. The one thing that sets your plan apart from a regular sales-assisted plan's billing model is the payment route, since you pay through AWS.